**Q: My test prompt only ever needs one lookup, so my multi-call code path never gets exercised. What fixture would trigger it?**

Ask one question that needs several independent lookups. On the Claude API with `claude-opus-5-6`, this message should trigger parallel tool calls, meaning several `tool_use` blocks in one response: "What's the weather in SF and NYC, and what time is it there?" Pair it with two tools: `get_weather`, with a required `location` string, and `get_time`, with a required `timezone` string. The second looks like this in Python:

```python
{
    "name": "get_time",
    "description": "Get the current time in a given timezone",
    "input_schema": {
        "type": "object",
        "properties": {
            "timezone": {
                "type": "string",
                "description": "The timezone, e.g. America/New_York",
            }
        },
        "required": ["timezone"],
    },
}
```

Count the returned `tool_use` blocks to verify that more than one arrived.